**40 plus 60 lines out of 800**

Forty lines for measuring the primary endpoint and sixty for measuring the secondary endpoints add up to the 100 lines planned for efficacy assessments in a generated protocol. Those 100 lines form Section 8.1, one part of an 800-line target for the whole of Section 8 (Study Assessments and Procedures). The numbers are the length guidance that Anthropic's clinical-trial-protocol skill, in the anthropics/healthcare GitHub repository, gives Claude.